**I always append Claude's final reply to the conversation history. Is there any reason the TypeScript MCP client example checks it first?**

Yes: the Messages API rejects an empty assistant message, so an empty reply must not be stored. In the Model Context Protocol (MCP) "Build an MCP client" tutorial (TypeScript MCP SDK 2.0.0 or higher), the query loop first handles responses whose `stop_reason` is `"refusal"` or `"max_tokens"`. After those checks, any `stop_reason` other than `"tool_use"` means no tool call is requested, so the loop ends:

```typescript
if (response.stop_reason !== "tool_use") {
  if (response.content.length > 0) {
    this.messages.push({ role: "assistant", content: response.content });
  }
  break;
}
```

`this.messages` is the history sent with each request, which lets Claude answer follow-up questions. The reply joins it only when `response.content` has at least one block, and the `break` runs either way.